The `sandbox` option of `ClaudeAgentOptions` takes the Python Agent SDK's sandbox settings as a dict. The resulting options object is handed to `query()`, and the loop sits inside a `try` block because `query()` raises when, for example, `failIfUnavailable` is set and the sandbox can't start. This example enables the sandbox, auto-approves Bash commands and sets `allowLocalBinding` under `network`.

```python
import asyncio

from claude_agent_sdk import query, ClaudeAgentOptions

sandbox_settings = {
    "enabled": True,
    "autoAllowBashIfSandboxed": True,
    "failIfUnavailable": True,
    "network": {"allowLocalBinding": True},
}


async def main():
    try:
        async for message in query(
            prompt="Build and test my project",
            options=ClaudeAgentOptions(sandbox=sandbox_settings),
        ):
            print(message)
    except Exception as error:
        print(f"Session ended with an error: {error}")


asyncio.run(main())
```